`kb://article-1234` is not a web address, yet it can label a document that Claude cites. The Claude API asks only that the label be a stable string, which lets a developer use an internal identifier in place of a URL. That value goes in the required `source` field of a `search_result` block, the content block for citable developer text:

```json
{
  "type": "search_result",
  "source": "kb://article-1234",
  "title": "Article Title",
  "content": [{"type": "text", "text": "..."}],
  "citations": {"enabled": true}
}
```